**Letting an srt session on Windows read a project or documents folder**

A sandboxed session may need a folder in the user's profile that holds projects or documents, or one like `%APPDATA%\Code` or `%APPDATA%\Anthropic`. The profile read grant of Anthropic Sandbox Runtime (Windows, alpha) does not list these, so it gives no read access to them. Because they also carry no deny, they are treated like any directory outside the profile. The session can use the folder as its working directory, or name it in the `filesystem.allowRead` setting.